The system prompt is where a developer building a Claude Opus 5.6 agent declares that an action needs approval no matter what the user says. Written there as a rule, it covers the case in which the user tells the agent to go ahead and the action must still wait. Prompt text does not guarantee compliance, though. For any rule that has to hold every time, the developer should add enforcement in the application as well, so that the outcome does not rest on the model's behavior alone.